**Q: Who is Anthropic's Prior Authorization Review Skill meant for, and what is it supposed to improve?**

According to its README, the Prior Authorization Review Skill in Anthropic's Claude for Healthcare plugin targets health insurance payer organizations, and it names three kinds: Medicare Advantage, Commercial, and Medicaid MCOs (managed care organizations). The README lists three points as the skill's value proposition. The first is consistent, auditable decision-making, the second is structured documentation for review processes, and the third is freeing clinical reviewers to focus on complex cases. One limit matters for these payers: the skill takes its coverage policies from Medicare, so for a commercial or Medicare Advantage plan review, payer-specific policies may differ and are not applied.